**Views and likes on our Threads posts look fine, but I suspect nobody is really talking. I believe the Automations.app plugin can check for that. True?**

True. The Threads Insights - Automations.app plugin, available in the Claude marketplace, has a skill named `threads-conversation-quality` for this question. It assesses whether Threads generated meaningful conversation rather than passive views or likes. The skill's description treats views and likes as passive signals and sets them apart from real discussion. For a team like yours, whose view and like counts already look healthy, it addresses whether the posts also led to meaningful conversation.